**Q: I assume Claude for Manufacturing gives me a list of ERP and CAD products to pick from during setup?**

It doesn't. In the Systems step, the plugin's `onboarding` skill has Claude ask one open question per category and name no product as an option. The four categories are orders and invoicing, design or CAD, maintenance, and documents and email. The opening question is: *"First, what you run. What do you use for orders and invoicing?"* The skill's reasoning is that a list of examples reads as the plugin's preference, whereas an open question lets you type what you actually run. Any product name is accepted, and so is an answer of none.